**`Ctrl+C` and `Ctrl+D` in Claude Code dialogs**

`Ctrl+C` and `Ctrl+D` behave differently when a dialog is open in Claude Code. In most dialogs, pressing either one twice closes the dialog and does not exit Claude Code. Since this doesn't hold for every dialog, a hint appears after the first press, saying whether the second press will close the dialog or exit. The two keys are reserved, which means they can't be rebound in `keybindings.json`.